`{"type": "managed"}` is the only backend type listed for a Managed Agents memory store in the Claude API beta on Amazon Bedrock. A backend says where a store's memories are kept. With this one, the service manages the memories itself. You don't supply an S3 bucket, and nothing is mounted in the sandbox.

```json
{
  "backend": {
    "type": "managed"
  }
}
```